**Briefing for Team Leads: What the Runway Connector Brings to Claude**

**What it is.** The claude.com marketplace lists Runway (runway.team) as a way to automate, coordinate and monitor a team's mobile app releases. Its connector for Claude provides AI agents with access to the team's Runway instance.

**What people can do with it.** The listing describes both questions and actions. On the question side, users can ask agents about their org, their apps and their releases. On the action side, agents can take steps to move releases forward. The integration also covers interacting with builds and buckets in Build Distro and managing the team and organization in Runway.

**Tools for the organization, apps and groups.** Five tool names relate to these subjects. `get_org` and `get_org_metrics` refer to the org, and `get_app` refers to an app. The two group tools are `create_user_group` and `delete_group`.

**Tools for checklists, regression and triage.** Another five names cover this area. Checklist items have a create tool and a get tool, `create_checklist_item` and `get_checklist_item`. Regression appears in `create_regression_items` and in `create_regression_step_checklist_item`. Triage appears in `create_triage_issue`. Four of these five names begin with create.

**Point to note.** The Runway connector is not limited to looking things up. Its tool list includes names that begin with create and delete alongside those that begin with get, which agrees with the listing's statement that agents can take actions as well as supply information.